**Shift handoff (sample): Claude Enterprise MCP tunnel managed by Argo CD**

*Context.* Our tunnel stack is installed under the name `mcp-tunnel`. Argo CD installs follow the Helm instructions wherever there are none specific to Argo CD. These procedures would apply to a research preview tunnel only on release 3.0.0 or later.

*Closed: the sync failed at setup.* I read the error first and corrected it:

```bash
kubectl -n mcp-tunnel logs job/mcp-tunnel-setup
```

Then I cleared the failed sync. This command removes the setup Job, its log and the other leftovers:

```bash
kubectl delete job,sa,role,rolebinding,netpol -n mcp-tunnel \
  --field-selector metadata.name=mcp-tunnel-setup
```

One object stayed, so I removed its `argocd.argoproj.io/hook-finalizer` finalizer with `kubectl edit`. The next sync failed at once with the original message. That case calls for one more sync, which went through.

*Open: a tunnel client keeps logging `relay authenticated`.* A client that is refused because the tunnel is at capacity waits and repeats that line. Please confirm before changing anything:

1. Read the tunnel client's log with no `--since` flag.
2. Search for `relay reports this tunnel at capacity`. It is written only in roughly the first minute of the wait.
3. Disregard an older match from a pod that shows `2/2` under `READY`.

If the line turns up on the waiting pod, stop a tunnel client that we don't need and keep the count below the tunnel maximum. Lowering `gateway.replicaCount` and applying the change is an option. If we decide that we have to run at the limit, the rollout strategy has to change.